Medgate, the telemedicine provider serving Switzerland and Germany, deployed Claude Code in a pilot that ran for three months. Four teams and approximately 15 engineers took part. Medgate worked on the pilot with OWT, a Swisscom company and consulting firm that has more than 200 experts across Switzerland. Anthropic's case study on the pilot calls OWT Switzerland's leading technology consultancy.